In Workload Identity Federation (WIF), the credential that authenticates a workload to the Claude API has two defining properties. It is short-lived, and it is issued by the developer's own identity provider. A SPIFFE deployment shows the pattern: SPIRE, the reference implementation of SPIFFE, issues a signed JSON Web Token called a JWT-SVID on demand, and the workload presents that token to Anthropic's token-exchange endpoint. When the exchange succeeds, the response contains an `access_token` that starts with `sk-ant-oat01-`.